**Accumulate and reconcile on a thread stream**

Accumulate and reconcile is the Claude Managed Agents (beta) pattern of collecting `event_delta` text under `(event_id, index)` and discarding it once the buffered `agent.message` arrives. It applies to session thread streams as written, because `event_start` and `event_delta` are shaped there just as they are on the session-level stream. The rule for multiple streams is one accumulator instance for each stream connection.